Preserving the prompt cache in an agent that uses async tools on the Claude Messages API means not inserting an entry into `tools` midway. Such an insertion invalidates the cache, and earlier thinking blocks can be affected too. The entry at issue is the one that becomes mandatory as soon as `messages` hold a tool result with `status: "running"`: the wait tool. Send it from the opening request onward, on each request that includes `tools`, with Claude Opus 4.8 or a newer model such as `claude-sonnet-5-5`.

```json
{ "type": "wait_20261101", "name": "wait", "max_wait_seconds": 600 }
```